# Worked example: tracing a hail claim through the sample Acme manual

Suppose that hail damages a car insured by Acme Insurance. Acme is an invented insurer whose "Auto Claims Adjudication Manual" is sample data in Anthropic's anthropics/claude-cookbooks repository on GitHub, at `cost_optimization/assets/policy_manual.md`. The IDs, form numbers, limits and thresholds in that manual are illustrations only, so the steps below follow fictional rules rather than real insurance requirements.

**Step 1: find the coverage type.** The manual starts with Section 1, "Coverage Types & Definitions", which gives coded definitions for collision, comprehensive, liability, uninsured/underinsured motorist, personal injury protection, rental reimbursement and full glass coverage. Hail appears under comprehensive (COV-COMP), which covers direct physical damage from causes other than collision.

**Step 2: meet the universal intake list.** Section 2, "Claim Intake & Documentation Requirements", first states what every First Notice of Loss (FNOL) must capture. For the hail claim, that includes the policy number, the date, time and location of the loss, a description in the insured's own words, and photos of the vehicle damage from a minimum of 4 angles. A recorded statement is preferred for losses above $5,000.

**Step 3: add the documents for the claim type.** Section 2 then moves to extra documentation by claim type, starting with collision and comprehensive in 2.2. The hail claim needs a repair estimate from a licensed facility or an independent appraisal, the title or registration, lienholder information if the car is financed, and an odometer reading with a photo. Because the cause is hail, the made-up insurer also asks for NOAA storm verification for the loss date and ZIP code.